A consultant preparing a market briefing wants to know what companies actually pay for, not what they say in surveys. She already works in Claude and would like to look up real spending figures from there.

Ramp Data, a plugin listed in the Claude marketplace, addresses this need. Its tagline reads "Search and analyze Ramp spend across 50,000+ businesses." The plugin works through the Ramp Data MCP, which enables Claude users to access Ramp Data. According to the listing, that data comes from billions of dollars in real corporate spend across those 50,000+ businesses, which is the kind of evidence the consultant is after. To get started, she opens the Ramp Data page in the Claude marketplace and selects "Add to Claude."